Gabriel prefers to wait for a review and read it before doing anything else. In his Claude Code terminal session, though, `/code-review` runs as a background subagent and delivers its findings when it completes.

There are three ways to make it run in the foreground:

* Run it non-interactively, with the `-p` flag or the Agent SDK. Claude Code waits for a local review and includes the findings in the response.
* Set `CLAUDE_CODE_DISABLE_BACKGROUND_TASKS` to `1`. This also turns off other background task features, so Gabriel should weigh what else he runs in the background.
* Run `/code-review` again while an earlier review is still in progress.

The choice matters with `--fix`, which applies the findings: a foreground review edits the working tree during Gabriel's own turn, so `/rewind` restores its edits as usual.